When a Claude for Government member imports a zip file of Claude Desktop data, the import compares two things: the tenant ID that the file carries as a label, and the tenant (the agency's deployment) that the member is currently signed in to. The file has no encryption, even though it bears this label. This check is part of the optional feature that administrators enable with **Export and import between computers**.